# Questions about a missing `user_message_uuid` in the TypeScript Agent SDK

Claude Code echoes the `uuid` of the message a turn answers in `user_message_uuid`, and lists all answered messages in `user_message_uuids`. These answers cover frames where one of the two is absent.

**Why does my second assistant message have no echo?**
Among reply frames, only first replies carry the field. Claude Code omits it on the others, and on subagent frames.

**Why does an entire turn have none?**
The turn may answer no message of yours, or the message it answers may have been sent without a `uuid`. Versions before v0.3.265 also echoed nothing on turns started by a message with `isSynthetic: true`.

**After a worker crash I got a zeroed result with no echo. Is that expected?**
Yes. A result that answers no message you sent omits the field, and the zeroed result after a crashed worker process is one of these.

**My message had a `uuid`, but the result lacks it. What else could be wrong?**
Check the Agent SDK version. From v0.3.265, every result of a turn that answered your message has the echo. Older releases had gaps:

- Before v0.3.265, it was missing from the success result of a turn started by a regular message (one without `isSynthetic: true`) when that turn sent no API request or ended with a deferred tool call.
- Before v0.3.246, it was also missing from error results.
- Before v0.3.216, no result had it.

**The single field is present but the list isn't. What should I match on?**
Match on `user_message_uuid`. A first reply or result of that shape was produced by an earlier Claude Code version; the list requires Agent SDK v0.3.259 or later.